At month's end, the owner of a catering company wants to look over what he has billed customers and check one particular cost he recorded. His records live in Zoho Books, and he wants to know which parts of them an automated workflow could read.

The Zoho Books plugin in the Claude marketplace, which connects MCP to Zoho Books for billing and finance workflows, includes three tools that match his needs. For bills sent to customers there are two invoice tools, and for recorded costs there is one expense tool:

```
list_invoices
get_invoice
get_expense
```

By their names, `list_invoices` covers many invoices, `get_invoice` covers a single one, and `get_expense` covers a single expense. Anthropic notes that it cannot verify a developer's tools will work as intended or won't change, so he should rely on the plugin only if he trusts its developer.